A finance manager at a regional distributor wants one assistant to help with three jobs: locating analyses her team already built, getting answers about last quarter's numbers, and turning a one-off spreadsheet exercise into a process that can be run the same way each month. Her company uses Alteryx, and she works in Claude.

The Alteryx plugin, listed in the Claude plugin marketplace on claude.com, is described as covering those three jobs. According to its listing, the plugin can be used to "Find Alteryx assets, answer business questions with Alteryx Auto Insights, and build and run workflows for governed, repeatable business analysis." Finding assets matches her search for earlier work, Alteryx Auto Insights matches her questions about the numbers, and building and running workflows matches the monthly process. The listing page has an "Add to Claude" link.